**How conversations and projects reach Claude Desktop from the government web app**

Conversations and projects from Claude for Government Web come across to Claude Desktop when the person who owns them copies them. Every user handles their own copy, once their Claude Desktop is up to date. Administrators can't export users' conversations from the web app on their behalf. The feature that each person runs for this is the Claude for Government Web import.